Before a browser is forwarded to a third party's authorization endpoint, a Model Context Protocol (MCP) server can check who actually opened the link. It verifies a login to either the MCP server or the MCP authorization server, and it verifies that the session user is the same person as the elicitation user. For this to happen first, the URL in the URL mode elicitation request leads to the MCP server's own page instead of straight to the third party. The non-normative example in the MCP 2026-07-28 specification calls that page the connect route.